Messages API streaming, the incremental delivery of Claude responses, has stable status on the Claude API, Amazon Bedrock, Claude Platform on AWS, Microsoft Foundry, and Claude Models on Google Cloud in both the Anthropic managed and Google managed forms. It is also stable on Amazon Bedrock's `bedrock-runtime` endpoint, with one difference: that endpoint does not stream plain server-sent events.